A product manager is scoping an AI feature that will take a quarter to release. He is unsure whether to design around what models can do this week or around what they may do by launch.

Rahul Sengottuvelu, Ramp's Chief Technology Officer, described Ramp's approach on Office Hours with Boris Cherny, the claude.com series in which Cherny talks with technical leaders. He said: "We’ve tried to build for what comes three to six months down the line, because when you’re building for what's available today, it might already be too late by the time you ship." The horizon he names is three to six months, and his reason is the time that passes before shipping. Building with future models in mind is one of the topics of the episode, which also features Ramp Staff Software Engineer Austin Ray.